When Anthropic cannot reach the issuer of an Idira Secure Workload Access trust domain, the trust domain's public keys have to get to Anthropic some other way for Workload Identity Federation with the Claude API. The ways of supplying those keys are called JWKS source modes, and an unreachable issuer calls for a different one than the mode that depends on the issuer being public. The mode with that requirement is `discovery`.